**Claude Design editing shortcuts, grouped by what they act on**

A Claude Design canvas contains artboards. Inside each artboard are layers, which may be text, shapes, or images and may nest inside one another.

| Action | Mac | Windows |
|---|---|---|
| Duplicate the selected artboard or layer | Cmd+D | Ctrl+D |
| Delete it | Delete or Backspace | Delete or Backspace |
| Undo, redo | Cmd+Z, Cmd+Shift+Z | Ctrl+Z, Ctrl+Shift+Z |
| Copy, paste | Cmd+C, Cmd+V | Ctrl+C, Ctrl+V |
| Cut a layer | Cmd+X | Ctrl+X |
| Group, ungroup layers | Cmd+G, Cmd+Shift+G | Ctrl+G, Ctrl+Shift+G |
| Move or reorder the current layer | Option+arrow | Alt+arrow |
| Flip horizontally, vertically | Shift+H, Shift+V | Shift+H, Shift+V |
| Select all | Cmd+A | Ctrl+A |
| Zoom in, zoom out, fit to window | Cmd+Plus, Cmd+Minus, Cmd+0 | Ctrl+Plus, Ctrl+Minus, Ctrl+0 |
| Show or hide layout guides | Shift+G | Shift+G |
| Open or close the properties panel | Cmd+\ | Ctrl+\ |

The result of Option or Alt with an arrow depends on the layer. One that is freely placed travels a pixel, or 10 with Shift. One that is part of a row, column, or grid trades places with its neighbor, going earlier for Up or Left and later for Down or Right.

The properties panel shortcut also moves focus, into the panel on opening and back to the "Properties" button in the top bar on closing. The panel's color, font, and other pop-ups take focus when opened, and Escape dismisses them. For text colors, the picker rates contrast with the background as good or poor.

Screen readers receive a short confirmation after a layer move, duplicate, delete, or undo.